How long does an agent's transcript stick around? In Claude Managed Agents (beta) it is kept until you delete it, because a session is a resource that holds state. On the related question of eligibility for zero data retention (ZDR), the answer for Managed Agents is no, apart from one case. That case needs two conditions together: the deployment is self-hosted, and it falls under Legacy ZDR.